The audiences component of the Spotify Ads API plugin, listed in the Claude marketplace, manages Spotify Ads API audiences. It uploads or replaces customer lists and creates custom audiences based on web events or ad engagement. It also creates lookalikes, lists, gets and edits audiences, and inspects eligible datasets.